Which method reads a self-streamed response body in the Anthropic Python SDK depends on the form wanted. Pieces come from `.iter_lines()`, `.iter_text()` or `.iter_bytes()`. The complete body comes from `.json()`, `.text()` or `.read()`. The usual return object comes from `.parse()`. Async code uses `async for` on the piecewise group, `await` on everything else, and `async with` around the call. All of these methods belong to responses opened through `.with_streaming_response`.

```python
import asyncio
from anthropic import AsyncAnthropic

client = AsyncAnthropic()


async def main() -> None:
    async with client.messages.with_streaming_response.create(
        max_tokens=1024,
        messages=[{"role": "user", "content": "Hello, Claude"}],
        model="claude-opus-5-6",
    ) as response:
        async for line in response.iter_lines():
            print(line)


asyncio.run(main())
```